**`models[]` does not reject unknown names in the Usage and Cost Analytics API**

`models[]` limits a usage or cost report to the models it names. On the legacy Claude Enterprise reports, a name that isn't recognized makes the request fail with a 400 error. On the beta Usage and Cost Analytics API, the same name raises no such error and simply matches nothing, so it contributes no rows to the result.